Suppose an application needs to hand contextual information to a language model, make its tools and capabilities available to an AI system, or form part of integrations and workflows that compose with one another. One open protocol covers all three needs in a standardized manner: the Model Context Protocol, known as MCP, which connects LLM applications to outside data sources and tools.